# Briefing: reading and analyzing Word files under the docx skill

**Subject.** The docx skill in the resume-generator demo of anthropics/claude-agent-sdk-demos gives Claude two ways to examine a .docx file: text extraction and raw XML access. The choice depends on what has to be seen.

**Text extraction.** When the text contents are all that is needed, the skill calls for pandoc, which converts the document to markdown. The skill credits pandoc with excellent support for preserving document structure, and notes that it can show tracked changes.

```bash
# Convert document to markdown with tracked changes
pandoc --track-changes=all path-to-file.docx -o output.md
# Options: --track-changes=accept/reject/all
```

The three values available for `--track-changes` are `accept`, `reject` and `all`; the command above uses `all`.

**Raw XML access.** The skill lists comments, complex formatting, document structure, embedded media and metadata as features that need the raw XML. For these, the document is unpacked with a script and its XML files are read:

```bash
python ooxml/scripts/unpack.py <office_file> <output_directory>
```

**Where to look after unpacking.**

- To find the main contents, open `word/document.xml`.
- To find comments, open `word/comments.xml`, which holds the comments that document.xml refers to.
- To find embedded images and media files, look in `word/media/`.

**Applying the rule.** A request to summarize what a report says is a text task, so pandoc is the route. A request to list the comments on that report, or to pull out its embedded pictures, falls under raw XML access. The first leads to `word/comments.xml` and the second to `word/media/`.